A three-person team behind a plant-identification app builds on the Claude API and hands the admin duties to its newest developer. Before planning a command-line helper, the developer wants to know how much of the job a program can take over.

The team's account is a Claude Console organization, the kind used for building with the Claude API, and three administrative APIs serve these needs. The Admin API manages members, workspaces and Developer API keys, which are the keys that call Claude. The Usage and Cost Analytics API reports token usage and cost. The Compliance API reads activity records; reading chats and files applies in Claude Enterprise.

The helper begins with a Console Admin API key, which only admins create. For activity records, the key must have been created after the Compliance API was turned on.